**First time reading IAM policies here. Which role puts transcripts into an EFS customer-held bucket, and what else can it do?**

That is the transcripts role, `anthropic-efs-${RoleDigest}-transcripts`, one of seven IAM roles in the Amazon S3 CloudFormation template for Enterprise Frontier Safeguards (EFS). Anthropic uses it for three things, all under the `transcripts/` prefix of the bucket: writing transcripts, listing them, and permanently deleting them.

Reading is the one thing missing. The role cannot read a transcript, and its policy contains no `s3:GetObject` grant. Its S3 actions are `s3:PutObject`, `s3:ListBucketVersions` and `s3:DeleteObjectVersion`, plus `s3:DeleteObject` for setup probes under `transcripts/test-setup/*`.